**Q: Can Claude use Omega Point to tell me why a stock jumped, and then help me find other securities with particular traits?**

Two capabilities of the Omega Point connector for Claude handle those jobs. The stock move explainer addresses why a name, meaning an individual stock, moved today or over a window of time, and it draws on factor decomposition plus live news. Security screening is the search side: it finds securities by factor, thematic and risk characteristics. Both are reached by asking Claude in plain language, and Omega Point says the answers are deterministic and tie out to its platform.